Each operating system keeps its machine ID in a different place: Windows in the `MachineGuid` registry value, macOS in `IOPlatformUUID`, and Linux in the file `/etc/machine-id`. Claude Code v2.1.326 or later, run with `OTEL_RESOURCE_INCLUDE_HOST=1`, reads that ID and exports it unhashed in its OpenTelemetry resource block. Where no ID is readable, as in a container built from an image without one, the attribute is left out. The attribute that carries this value is `host.id`.